# Troubleshooting: Claude Code cloud features are unavailable in a HIPAA-ready organization

**Symptom.** In a Claude Enterprise organization with a Business Associate Agreement (BAA), cloud sessions or Remote Control can't be used. These features become available to an Owner under the unified HIPAA configuration, an organization setting, so most checks start at **Organization settings > Data and privacy**.

**The unified configuration isn't applied.** Have an Owner look below the **HIPAA configuration** row. A **Unified HIPAA configuration** row showing a check mark, with no button, confirms that it is applied. A button that reads just **Apply HIPAA configuration** means it isn't, and pressing the button doesn't apply the unified configuration. Reach out to your Anthropic account team, or to Anthropic Support if you have none. Ask them as well when the page shows none of the expected rows or buttons.

**The waiting period is still running.** The wait after applying is at least 1 hour, and the **Unified HIPAA configuration** row shows its end time meanwhile.

**Zero Data Retention is still being turned off.** For organizations with Zero Data Retention for Claude Code, applying the configuration ends it, with no way to reverse that. Anthropic switches it off automatically, usually about an hour later. In the interval the row says **Cloud features aren't available yet**, and cloud sessions, cloud scheduled tasks, and Remote Control stay unavailable. A message that remains a day after applying calls for contacting the account team.

**A toggle is off.** After the wait, an Owner enables **Cloud sessions** at **Organization settings > Claude Code**. **Remote Control** is a separate, optional toggle there that needs cloud sessions on.